**I told Claude to skip the intro sentence and it nearly always does. What else is there for the leftovers? Prefill isn't available on my model.**

On Claude 4.6 and later models and Claude Mythos Preview, which reject last-turn prefill, you have four techniques against preambles. The first is a direct system prompt instruction, and it may help to compare yours with this wording:

```text
Respond directly without preamble. Do not start with phrases like 'Here is...', 'Based on...', etc.
```

The other three change the shape of the output: direct Claude to write inside XML tags, use structured outputs so the response follows a schema, or use tool calling. If an occasional introductory line still slips through, strip it in post-processing on your side.